Aboard a ferry with patchy connectivity, a crew-rostering tool listens to its agent. Sometimes the feed dies midway with an odd runtime error, and sometimes the connection can't be made at all.

For Claude Managed Agents (beta), Anthropic's TypeScript reference loop treats these cases separately. Any error while iterating an already open stream leads to a reconnect, since some runtimes raise their own error when a stream times out. An error while connecting is filtered:

```typescript
} catch (error) {
  if (!(error instanceof Anthropic.APIError)) throw error;
  const status = error.status ?? 500;
  if (status < 500 && ![408, 409, 429].includes(status)) throw error;
  console.log(`Connecting failed, retrying: ${error}`);
} finally {
  stream?.controller.abort();
}
await sleep(1000);
```

Only an `Anthropic.APIError` with status 408, 409, 429, 5xx or no status is retried there; everything else is thrown. The `finally` block closes the old stream, and the loop waits 1000 ms before reconnecting.